**Authentication requirement and other listing conditions**

**Authentication requirement** is a setting on a Claude connector's listing, and it must be **Always required** for the connector to show up with a test button in the Claude Console. Sign-up from your connector (beta) also expects the listing to be published, to be **Verified**, and to have no more than one server address. The Claude account that looks for the connector must hold two roles: Console Admin and a role that manages the listing.